When a plugin stopped loading in the Claude tab of a third-party (3P) Claude Desktop deployment after the 2026-12-15 update, one cause to check was removal from its marketplace. Version 19.28495.1 brought the Claude tab in line with Code: a delisted plugin no longer loaded. The change also reached back, so plugins delisted earlier quit at this update. The file that decides the matter is the marketplace's `marketplace.json`.